**Getting a sample-based gateway to accept Claude Tag's Control subject token**

Claude Tag's connection check fails unless the gateway answers 2xx to a token for your **Control subject**, and a missing control subject is a usual reason for refusing it. If you deployed Anthropic's sample, list that subject under `principals`, put your real organization ID in the entry, and give it an empty services list:

```yaml
allowed_services: []
```

The file to edit is `config.yaml` in the sample gateway from github.com/anthropics/claude-tag-wif-gateway-sample, which you connect through Federated agent access.